**Who can read stored Claude credentials on an Office machine**

An administrator account on a computer can read the sign-in credentials that Claude for M365 keeps in browser storage, whereas another standard account on that computer cannot. The reason is that the add-in applies no encryption of its own to these credentials and relies on the operating system account as the boundary around the browser copy. Protection for the device at rest comes from disk encryption, and only on devices that use it.